**I plan to match Claude Academy enrollments to employees by email. Every record has one, right?**

No, the email can be missing. In results from the List Academy Enrollments endpoint (Claude Enterprise organizations only), the `actor` field identifies the member whose enrollment it is. An actor of type `user_actor` has `email_address`, which is null if the member has no verified email, and `user_id`, a tagged ID string with the `user_` prefix.

```json
{
  "email_address": "user@example.com",
  "type": "user_actor",
  "user_id": "user_01WxYzAbCdEfGhJkMnPqRsTu"
}
```

Check `actor.type` before reading either field. Other actor types can be added, so code should read `user_id` and `email_address` only after confirming that the type is `user_actor`.